The default immigration intake in the client-intake skill of Anthropic's legal-clinic plugin, used when the clinic has no template of its own, has six items. It covers current status and how the client entered; any prior applications, removals or encounters with ICE/CBP; country conditions relevant to any asylum or withholding claim; family members and their statuses; criminal history; and timeline urgency, meaning pending hearings, deadlines or NTAs (notices to appear). The criminal history item is marked as sensitive, with an instruction to explain why the question is being asked.